**A new prompt, the same blank page**

Samuel consults for several engineering teams, and each one wants its Claude prompt checked. Every engagement starts with him improvising sample inputs from nothing, and he would like a routine he can reuse.

Generating an evaluation dataset with Claude, as shown in the Claude Academy course "Claude with Amazon Bedrock", gives him a repeatable process for creating test data that matches a specific use case. The course defines the prompt's goal, asks Claude for matching tasks as a JSON array of objects with a `"task"` key, parses the reply in Python, and saves it to `dataset.json`. Its own use case is AWS-related Python, JSON, and regex tasks; Samuel would describe each team's tasks instead.

Dataset generation is the foundation rather than the whole workflow. The next steps are running evaluations and measuring prompt performance.